`${VAR_NAME}` substitution works in all MCP configs of a Cowork plugin, according to Anthropic's create-cowork-plugin skill. `${CLAUDE_PLUGIN_ROOT}` expands to the plugin directory, and the skill says to always use it for portability. Any other name, written generically as `${ANY_ENV_VAR}`, draws on the user's environment variables:

```json
"env": {
  "API_KEY": "${API_KEY}"
}
```

The skill also instructs authors to document all required environment variables in the plugin README.